**A moderator says yes, but the world belongs to the owner**

A game-server hosting panel includes a Claude Opus 5.6 agent that moderators command. The developer added Anthropic's text for reducing check-ins to the Claude API system prompt, and one of its sentences matters for world resets:

```text
If the user knows and still says to go ahead, do it, unless a rule requires the approval or the stakes are very high.
```

An informed moderator's go-ahead may therefore be enough for Claude Opus 5.6, with two exceptions: a rule demanding approval, or very high stakes. Since resets need the owner regardless of what a moderator says, the developer states that as a rule in the system prompt:

```text
Resetting a world requires the server owner's approval, even if a moderator says to go ahead.
```

A prompt is no guarantee. Because this rule must always hold, the panel's own code also rejects any reset that lacks the owner's recorded approval.